Two engineers at an online language school disagree about connecting their Claude-based ticket router to the help desk. One wants the help desk to call their code. The other wants their code to check in at intervals. Neither has looked at what the help desk software offers.

That is the thing to look at, because the choice between push-based and pull-based integration of Claude ticket routing depends on what APIs the support ticketing system provides. Push-based routing relies on the system sending webhook events to a routing service. Pull-based routing relies on the code fetching the latest tickets on a schedule.

If only one is available, the matter is settled. If both are, the trade-offs apply: push-based is more web-scalable but needs a public endpoint, while pull-based is easier to implement but sensitive to how often it pulls.